`BetaToolResultBlockParam.Content.ofString(...)` wraps text as the result of a tool in the beta tool runner of the Claude API's Java SDK. A tool's lambda returns a `BetaToolResultBlockParam.Content`, which the runner sends back to Claude. When the result is a number, it is turned into a string before wrapping, here with `String.valueOf`. `CalculateSum` is the tool's input class, with two `double` fields.

```java
static class CalculateSum {
    public double a;
    public double b;
}

BetaRunnableTool calculateSum = BetaRunnableTool.of(
    CalculateSum.class,
    input -> BetaToolResultBlockParam.Content.ofString(
        String.valueOf(input.a + input.b)));
```